Every Friday, an engineer at a museum audio-guide company opens each Claude Platform workspace created that week, compares its storage and encryption choices with a team standard, and emails whoever got them wrong. She wants bad settings stopped at the door.

Enterprise Frontier Safeguards (EFS), which is in beta, offers this through the **Policy for new workspaces** in the Claude Console. Anthropic enforces it by refusal: a request that would create a workspace, or change one, in a way that breaks the policy doesn't go through.

She sets it on the Data retention page, with **Organization** selected at the top. Her Friday review still has one job left, because saving the policy leaves workspaces that already exist exactly as they were. To move one of those onto EFS, she turns EFS on for that workspace itself.